Claude Models on Google Cloud (Google managed) offers fast mode, which raises output tokens per second at premium pricing, through the Messages API. Three models have it available on this platform: Claude Fable 5.2, Claude Mythos 5.2 and Claude Opus 5.6. Claude Opus 5.5 is not listed for fast mode here, and Managed Agents has no fast mode entry on the Google managed platform.